**`invite_already_exists` (Claude API Invites error)**

`invite_already_exists` is one of the four error codes of the Claude API's organization Invites resource, and it has HTTP status 400. It means that a pending invite already exists for the email address. The error message names that invite, which identifies the pending invitation that caused the error.

```
error_code: "invite_already_exists"
```